**Q: Say Common Room only has someone's name, title, email and a few tags. Does Claude pad out the profile anyway?**

It is instructed not to. The Common Room plugin's contact-research skill (in `anthropics/knowledge-work-plugins`) treats this as sparse data, and its own example is a record with only name, title, email and tags where `sparkSummary`, the property holding Common Room's Spark research, is null. In that case the skill says "Don't fill the template." Claude shows only what Common Room returned, lists what is missing, and adds any web findings on the person's name and company.